Reviewing automated grades for her travel agency's assistant, Ingrid notices something odd. One reply with extra tips passed, while another with a harmless added suggestion failed. She wonders whether her setup is broken.

The same pattern appeared in the Claude Cookbook's retrieval augmented generation (RAG) guide from July 2, 2024, where a Claude model judges generated answers against reference answers. In the recorded run, the judge was Claude 3.5 Sonnet, and it treated extra detail inconsistently. It usually accepted added elaboration. Yet it marked one answer false for mentioning a developer community that the reference answer did not include, while conceding that the claim did not contradict the reference. It reasoned that evaluation should be conservative about unsupported additions. In that guide's format the judge's reasoning appears in `<explanation>` tags beside the `<is_correct>` verdict, so Ingrid can read it for each false result and spot such cases.